Tomasz, a platform engineer at a publishing house, is writing a wrapper script around tunnel calls on the Claude API. He copied the authorization header from another script and wonders whether anything else has to be sent, and whether he can treat the interface as fixed for the next year.

He needs one more header, and he should not assume stability. The Tunnels API is in research preview. Requests to it, such as `POST /v1/tunnels/{tunnel_id}/rotate_token` for replacing a tunnel's connector token, require this header:

```
anthropic-beta: mcp-tunnels-2026-06-22
```

Research preview also means that the Tunnels API may change without a deprecation period. Tomasz sets the header once in his wrapper so that every tunnel request carries it, and he keeps the tunnel code in one file that is easy to update.